Harvey's Workflows product takes a human-in-the-loop approach, meaning a person reviews the work as it progresses. Niko Grupen, Head of Applied AI at the legal AI company, described it in Anthropic's case study: "At every checkpoint you can step in—add, edit, delete, or reshape content—before giving it your stamp of approval." After that approval, he explained, the Harvey system comes up with the final work product.